**Where `claude -p --cloud <session-id>` can run**

The Claude Code follow-up command works from any machine on which you have logged in with `claude auth login`:

```bash
claude -p "your message" --cloud <session-id>
```

It also works wherever the cloud session executes, whether on Anthropic-managed infrastructure or on an organization's self-hosted environment. The CLI authenticates with your Anthropic account credentials and sends no local session state. For that reason, the machine that issues the command doesn't have to be the one that started the session.